A third-grade teacher suspects some of her students arrive believing that heavy things always sink. She has no recent assessment results, and she wants to help them rethink the idea without handing them the answer.

With no formative assessment data, the science reference of the `k12-lesson-differentiation` skill in Anthropic's anthropics/k12-teacher-skills repository assumes a below-level student who likely holds a common misconception. For that default profile, the primary scaffold is the sensemaking conflict frame: "I thought ____ but I observed ____". It sets the student's prior idea beside what they saw. The default scaffolding runs in order: structured observation prompts first, then misconception-surfacing sentence support, then a CER frame for claim, evidence and reasoning. The reference adds a limit: "Do not pre-scaffold the explanation content." Her students get help noticing and organizing, and the explanation itself stays theirs to build.